Two status values mark the opt-in to Amazon Bedrock zero data retention (ZDR) for your customers: `eligible` is what you check for first, and `enabled` means the AWS account is opted in. Console users wait for Anthropic's approval, click **Opt in** on the card in **Trusted access programs**, and confirm with **Opt in** once more. With the AWS CLI, the first command below checks the status and the second performs the opt-in:

```bash
aws bedrock get-trusted-access-program \
  --program-identifier anthropic-zdr-platform \
  --region us-east-1

aws bedrock put-trusted-access-program-account-enrollment \
  --program-identifier anthropic-zdr-platform \
  --opt-in enabled \
  --region us-east-1
```